A recipe-planning app has a workspace configured with zero data retention (ZDR). The developer now wants to add the company's own encryption key to that same workspace and needs to know whether its retention setting qualifies.

Customer-managed encryption keys (CMEK) on Claude Platform have a rule about where a key may go. A key can be attached only to one of two kinds of workspace: one with **Standard data retention**, which is 30 days, or one that uses Enterprise Frontier Safeguards (beta). Before attempting to attach the key, the developer should check which of these describes the workspace. If neither does, the key can't be attached there, and the app's work needs a workspace with Standard data retention or Enterprise Frontier Safeguards in order to be encrypted with the company's key.